One GitHub Actions job grades practice essays for a test-prep site, and a dozen similar jobs will follow next quarter. The developer wants to click through keyless Claude API access for the first job and script the rest.

Workload Identity Federation supports both routes. For the first job, an organization admin opens the Workload identity page in the Claude Console (`platform.claude.com/keys/workload-identity`) and selects **Connect workload**. This wizard creates all three required resources in one guided flow: the issuer, which registers the identity provider, the service account, which is the identity the job acts as, and the federation rule, which binds the two. It then verifies the connection end to end.

For the later jobs, the Admin API manages these resources programmatically. It has reference pages for service accounts, federation issuers, and federation rules, with parameter details and response schemas.